Quiz nights generated by a pub-trivia app begin on Claude Haiku 5.5, and a router sometimes passes the thread to a Claude model without preserved thinking. The developer wrote a branch that strips `block_binding` before each handoff and wonders whether it earns its place.

Often it does not. `block_binding` is the beta control for preserved thinking, the Claude API's check that replayed `thinking` blocks match their earlier conversation. Under the header `thinking-binding-controls-2026-08-01`, the object is accepted wherever the request's `thinking` type allows it. It can stay in every request across a switch, provided each model in the route accepts it with the type sent. On models that run the check, that type is `adaptive`; with `"disabled"` it is a 400 everywhere.

A model without preserved thinking treats the object as a no-op but still reports model-check drops, meaning blocks that the current model cannot read, with reason `model_binding_mismatch`.